`my-agent/.env` is the file that receives the founder's API key in Anthropic's launch-your-agent skill for Claude Code, but only when the key is missing from the shell. The skill tells Claude to check the shell environment first and to skip the request if the key is already set. Otherwise Claude pre-creates the file with chmod 600 permissions and has the founder paste the key into it via its absolute path. The key is never pasted into the chat.